**My Claude API response stopped with a tool call that came from Claude's own code. How do I get that code running again?**

That pause is normal in programmatic tool calling, the feature in which Claude writes code that calls your tools inside a code execution container (tool version `code_execution_20260120` or later). Run the requested tool yourself, then send a new Messages request. Put the whole conversation in `messages`: the original user message, then the assistant turn with its `text` block, its `server_tool_use` block (the code run) and its `tool_use` block, keeping the `caller` field that records who made the call. Finish with a user message holding your tool result. The API uses that request to resume the waiting code.